**`/resume` and `/teleport` during Remote Control**

`/resume` switches conversations in a Claude Code terminal, and `/teleport` pulls a cloud session into it. While Remote Control links the terminal to a phone or browser, neither command sends the new conversation's earlier history to the connected device, and `/resume` doesn't send its title either. New messages in both directions go to and from the conversation now open in the terminal. To work on the original conversation from the device again, run `/resume` in the terminal and switch back. If the session has a share link, or Claude Code can't check for one, Remote Control disconnects instead (v2.1.324 or later).